**A brewing assistant upgrades one model but forgets the other**

A homebrewing app answers recipe questions and lets its main model ask a second model for guidance on off-flavors. The developer moves the main model to Claude Sonnet 5.6, leaves Claude Sonnet 5.5 as the second one, and gets a 400 error.

This setup uses the advisor tool, which is in beta, and Claude Sonnet 5.6 accepts only certain advisors:

* Claude Mythos 5.2, 5.1 or 5
* Claude Fable 5.2, 5.1 or 5
* Claude Opus 5.6, 5.5 or 5
* Claude Sonnet 5.6 itself

Any other advisor, including Claude Sonnet 5.5 and Claude Opus 4.8, makes the request fail and has to be replaced with one from the list. The advice then comes back encrypted in an `advisor_redacted_result` block that the app's code can't read.